**Worked example: switching a TRES organization to FIFO**

A user of the TRES Finance plugin for Claude Code asks, "Change our cost basis strategy to FIFO." The tres-settings-management skill prescribes the following handling.

First, Claude is to confirm the organization:

```graphql
query { admin { orgName } }
```

It then tells the user "You're connected to {orgName}.", with the returned name filled in.

Next comes the read that must precede any mutation (a GraphQL write). The organization is resolved from the auth token, so no org ID is passed, and only the field relevant to the question is requested rather than every field at once:

```graphql
query {
  admin {
    orgName
    organizationSettings {
      costBasisStrategy
    }
  }
}
```

Suppose the current strategy is LIFO. Claude is told to present a before/after summary table:

| Setting | Current Value | New Value |
|---|---|---|
| `costBasisStrategy` | LIFO | FIFO |

`costBasisStrategy` is one of six settings the skill marks as high-risk, so a warning accompanies the table: changing it mid-period can cause recalculations across the entire org. The other five are `disableAutoCommit`, `skipCostBasis`, `commitStrategy: SKIP_ALL`, `enableMultiEntity` and `allowShort`.

Claude must then ask, "Shall I apply these changes to {orgName}?" and wait. Only once the user confirms does it run the change:

```graphql
mutation {
  setOrganizationSettings(
    costBasisStrategy: FIFO
  ) {
    organizationSettings {
      costBasisStrategy
    }
  }
}
```

The last step is to show the user the confirmed result from the mutation response.